**How to take an inventory of Claude Files API uploads with the TypeScript SDK**

An application that has uploaded reports to the Claude Files API over several months may need to see which files exist and how large they are. The Anthropic TypeScript SDK (version 0.119.0 or later, with no beta header) supplies this through `client.files.list()`.

First, create a client and loop over the listing. The result is consumed by asynchronous iteration, so the loop is written with `for await`:

```typescript
import Anthropic from "@anthropic-ai/sdk";

const client = new Anthropic();

for await (const f of client.files.list()) {
  console.log(`${f.id}: ${f.filename} (${f.size_bytes} bytes)`);
}
```

Next, read the three fields that the loop prints. `id` is the file ID that other calls use to address the file, `filename` is its name, and `size_bytes` is its size in bytes.

Those fields are enough to total the storage in use, which is worth knowing because an organization has 1 TB of Files API storage:

```typescript
let totalBytes = 0;
for await (const f of client.files.list()) {
  totalBytes += f.size_bytes;
}
console.log(`Total: ${totalBytes} bytes`);
```

Finally, when only one file is of interest and its ID is already known, skip the loop and request that file's metadata:

```typescript
const meta = await client.files.retrieveMetadata("file_011CNha8iCJcU1wXNR6q4V8w");
console.log(meta.filename, meta.size_bytes);
```

Running the listing costs nothing, since list is a free file operation, as upload and delete are. Input-token billing applies to file content that is used in messages.